**Is the one-time URL spent after a file error?**

A file error in the browser leaves the single-use viewer URL for a Claude Managed Agents session intact. Paste the address from your terminal into the browser's address bar before 2 minutes have passed since it was printed. Errors like `ERR_FILE_NOT_FOUND` or "File not found" arise when the browser cannot access the system's temporary directory, where the latest `ant` CLI version places the redirect file through which `ant beta:sessions connect --web` opens the session viewer.